# Troubleshooting: the Linked billing code exchange fails

**Applies to:** Linked billing in the Claude Platform OAuth beta, at the step where your back end redeems the authorization code that `auth.claude.com` returned after a customer approved your app.

**The request in question.** The exchange is an HTTP POST to `https://auth.claude.com/v1/oauth/token`. Its JSON body has `grant_type` set to `"authorization_code"`, `client_assertion_type` set to `"urn:ietf:params:oauth:client-assertion-type:jwt-bearer"`, and values for `code`, `code_verifier`, `redirect_uri`, `client_id` and `client_assertion`. The `code_verifier` is the PKCE secret that your back end created for this approval. The `redirect_uri` is the one from your pushed authorization request, which started the approval.

**Symptom: `unauthorized_client`.** The cause is usually in the app's setup. Check whether the app lacks an operator service account (the identity that your back end sends requests as), whether it lacks a default workspace, and whether that workspace is archived.

**Symptom: `invalid_grant`.** Four causes are possible:

- The redirect URI was wrong.
- The verifier was wrong.
- The code had expired. Codes are valid for only 5 minutes, which is why the exchange should happen right away.
- The code had already been used.

A wrong redirect URI or verifier consumes the code. Correcting the value and resending that code won't help, and the customer must go through approval again.

**Symptom: the request timed out.** Handle this differently from `invalid_grant`. Send the same code one more time.

**Symptom: there is no code to exchange.** Look at the callback's parameters. If `error` appears where the code would be, the approval did not produce a connection.